**What can I put in the `agent` field when I create a Claude Managed Agents session? Just the ID?**

A plain ID is one of three accepted forms in the Managed Agents beta. The string is shorthand for the agent's latest version. An object of type `agent` names a specific version. An object of type `agent_with_overrides` changes parts of the agent's configuration for that one session, and its `version` is optional. One example of each, as values for `agent` in the CreateSession body:

```json
"agent_abc123"
```

```json
{ "type": "agent", "id": "agent_abc123", "version": 4 }
```

```json
{ "type": "agent_with_overrides", "id": "agent_abc123", "system": "Answer briefly." }
```

Use the string when you want the newest version, the second form when you need a fixed one, and the third for session-local changes.